The Mintlify connector for Claude links Claude to a user's documentation in Mintlify. Its Claude marketplace listing names what Claude can do once the two are connected: search across every page of the documentation, read content and edit it directly, and ship changes. The search covers all pages of the documentation rather than a single one.